**An alert rule that disconnects too eagerly**

A game studio's quest-dialogue service has an automation: when renewing a customer's credentials returns `invalid_grant`, it immediately cuts the customer off and emails a reconnect link. A reviewer asks whether that reaction is right.

It skips a step. For a Linked billing connection with a refresh token, in the Claude Platform OAuth beta, two refresh problems point toward linking the customer again: a refresh that returned `invalid_grant`, and a failed refresh that made you stop refreshing that customer. Before relinking in either case, rule out a suspension and rule out a cause on your own side.

Relinking has a cost, because the unlink halts billing through the connection until a new approval's code is exchanged. The automation should flag the failure for those two checks and start the unlink and approval only once both are cleared.